**From `input.pdf` to a verified `output.pdf`**

Getting a blank form filled and checked takes five steps when an Agent Skill with code names the precise command to run:

1. Run `python scripts/analyze_form.py input.pdf`, which saves the fields to `fields.json`.
2. Edit `fields.json` to add a value for each field.
3. Run `python scripts/validate_fields.py fields.json` and fix any errors before moving on.
4. Run `python scripts/fill_form.py input.pdf fields.json output.pdf`.
5. Run `python scripts/verify_output.py output.pdf`.

If Step 5 fails, Claude goes back to Step 2, the field mapping. The sequence is the PDF form filling workflow, an example of workflow steps that state exact script commands.